Marisa runs IT at a logistics company that is rolling out Claude Enterprise. She has settled what Claude may reach, and now she notices that employees are building their own reusable setups and passing them to coworkers. She wants to know where that belongs in her rollout plan.

It belongs under Governance, the third of the five decisions in a Claude Enterprise deployment. Governance covers three types of customizations: skills and plugins (packaged workflows and toolkits), projects (workspaces with persistent context and files), and organization instructions (always-on guidance for Claude). They sit together because each raises one question at a different layer: how much of what one member sets up can reach other members? Marisa should review all three and then choose a posture, meaning her organization's rule for who may create, share, and scale them.